**I assumed Ricoh USA picked Claude 2 on Bedrock for a customer-facing chatbot. Was that the reason it gave?**

The stated reason was different: data generation. Ashok Shenoy, Vice President of Portfolio Development at Ricoh USA, said the company wanted to integrate a large language model that could produce high-quality training datasets while preserving data integrity and customer security. In Anthropic's August 23, 2023 announcement, Shenoy said: "We selected Claude 2 on Amazon Bedrock for its proficiency in generating this data, as well as its adherence to stringent standards including HIPAA and SOC II." The statements about proficiency and standards are Shenoy's, made on behalf of Ricoh USA at that time.